**I'm new to the Claude API. My chat UI sits blank for ages while the model reasons. How do I show a little "working on X" line with the Python SDK?**

Use thinking titles, a beta Messages API feature that streams short status lines during reasoning. Three things are needed: a streamed request, `thinking.display` set to `"titles"`, and the `thinking-display-titles-2026-12-01` beta.

```python
client = anthropic.Anthropic()

with client.beta.messages.stream(
    model="claude-opus-5-6",
    max_tokens=16000,
    betas=["thinking-display-titles-2026-12-01"],
    thinking={"type": "adaptive", "display": "titles"},
    messages=[{"role": "user", "content": "Plan a database migration."}],
) as stream:
    for event in stream:
        match event.type:
            case "thinking":
                print(event.thinking, end="", flush=True)
            case "text":
                print(event.text, end="", flush=True)
```

Streaming is essential. On a non-streamed request, the API handles `"titles"` as if it were `"omitted"`.